**Q: Python SDK, `fallbacks` param. Do I enable the beta once, or what?**

You send it every time. Server-side fallback, which has the Claude API retry a refused request on another model, is in beta, and each request must carry the beta named `server-side-fallback-2026-07-01`. In the Anthropic Python SDK, call `client.beta.messages.create(...)` and pass that name in the `betas` list:

```python
client = anthropic.Anthropic()

response = client.beta.messages.create(
    model="claude-opus-5-6",
    max_tokens=1024,
    fallbacks="default",
    messages=[{"role": "user", "content": "How do I prevent buffer overflows in C?"}],
    betas=["server-side-fallback-2026-07-01"],
)
```

If several places in your code build requests that use `fallbacks`, each of them needs the `betas` argument.